**Can we launch with a placeholder and update it later?**

*Our identity team hasn't settled the final scope list. I'd like our Owner to add the connector for our tunneled MCP server today and adjust Tunnel OAuth configuration next week.*

Wait for the final list if you can. In Claude Enterprise, the values in **Tunnel OAuth configuration** (issuer, endpoints, and scopes for OAuth through an MCP tunnel) can't be changed once the Owner has added the connector. The way to change any of them is to remove the connector and add it again with the corrected values. Removal has a cost: every member has to connect again afterward. Review each value before you pass it to the Owner.